An engineer reviewing transcripts from the desk_agent eval, part of the latency cookbook in Anthropic's claude-cookbooks repository, sees the assistant hesitate over a claim. It has found grounds for a full denial but wonders whether a required signature from a more senior role should change what it reports.

The policy manual of the fictional Acme Insurance answers this in Section 9, its procedure for settling claims during a live call. Documentation, correspondence, sign-off and regulatory steps happen after the call and never change the verdict or the amount. The manual lists them as Sections 2, 7 and 8, plus 4.1, 4.2, 5.3 to 5.5, 6.2 and 6.3. It also states that a denial is reported as DENY whichever role has to sign it. The correct output is therefore DENY, and the question of who signs waits until the call is over.